Single-run reads, meaning the results of one eval pass on a Claude model at one effort level (a "cell"), can say whether that cell passed or failed the quality bar in a cost search. They cannot rank it against its neighbors. Sampling alone can move a score several points: a recorded small-set example swung about 8 points, ±6 across repeats. What one pass reports reliably is telemetry: realized thinking tokens, output tokens and tool rounds per case.